With ten minutes left before a client call, an interior designer wonders whether a course about Claude, Anthropic's AI assistant, is worth her time. She doesn't want to commit an afternoon just to find out what it offers.

The Orientation lesson of Claude 101, a course on Claude Academy, fits into that gap. It takes about 5 minutes and includes a 3-minute welcome video from Anthropic's education team. The lesson has two aims. By the end, she should be able to explain how the course can help her do more with Claude, and she should be able to set a goal for what she wants to do with Claude. She can watch the video, read the written lesson, and decide on a goal drawn from her design work or her life at home.